# Decision guide: responding to a failed policy check on an SSH host in Claude Desktop

Claude Desktop 3.6556.1 or later asks Claude Code on the host of an SSH remote session which permission rules are in force. On failure the session keeps running and shows "Your organization's policy isn't fully applied on <host>", unless the sandbox's `overridden` message is already on screen. Devices on the local configuration file may see it begin with `The policy set in Setup`.

**Which failure occurred?** If your collector received `desktop_ssh_policy_check_failed`, read `reason`:

* `rules`: none of the deny and ask rules sent with your policy appear as managed policy. Such rules come from settings including read-only folders, non-`allow` entries in `builtinToolPolicy`, scoped `disabledBuiltinTools` entries like `Bash(curl *)`, and a managed MCP server's `toolPolicy` values `blocked` or `ask`.
* `claude_code`: Claude Code itself says it left your policy out. The check fails this way when a limit from your policy is missing from the managed settings it uses instead.

Check `backend_kind` too, since `wsl` marks a Code session in WSL rather than `ssh`.

**Does a `policyHelper` supply the host's managed settings?**

* No: set `parentSettingsBehavior` to `"merge"` in those settings, which would otherwise replace your policy. The value applies to every application that starts Claude Code under them and lets that application's allow rules and sandbox allowlists apply.
* Yes: add the missing limits to what the helper returns. The session's message names them when Claude Code says which settings it applies.

**How do you see that the check now passes?** Look at the session, where a message still on screen gains "Your organization's policy applies on `<host>` again." The collector gets no recovery event.